**Non-goals are an optional extra once the goals are clear, right?**

Anthropic's write-spec skill, in the product-management plugin, takes the opposite view. Its tip reads: "Non-goals are as important as goals. They prevent scope creep during implementation." Non-goals are the things a spec explicitly places out of scope, and the skill recommends writing explicit ones in every spec. Its product requirements document format calls for 3-5 of them, each with a brief rationale.

A related recommendation for preventing scope creep is to separate "v1" from "v2" clearly in the spec, so that readers can tell what belongs to the first version and what comes later.